**One schedule page, refreshed in place**

A volunteer coordinator has a TypeScript Agent SDK agent that republishes a shift schedule as a hosted page. Every run creates another copy, and the browser tab shows no useful name. Two fields of the `Artifact` tool, which publishes local `.html` or `.md` files as hosted artifact pages, fix this. `url` points the publish at an existing artifact, which is then updated in place and no new one is created. `title` names the page in the browser tab and the gallery when the HTML file lacks a `<title>` tag.

```json
{
  "file_path": "schedule.html",
  "url": "<URL of the existing artifact>",
  "title": "Shift schedule"
}
```

The tool is off by default in Agent SDK sessions. Publishing needs every condition in the artifacts availability table, which API-key-authenticated sessions don't meet.